**Q:** We're only rolling out project tags now. Once I tag our existing claude.ai projects, last quarter's spend will get attributed to those codes retroactively, right?

**A:** It won't. In Usage and Cost Analytics API reports by project tag (beta, Claude Enterprise only), usage counts toward the value that its project had when the usage occurred. A project tag is a label on a project, such as the key `cost_code` with the value `CC-4410`. Setting one today doesn't move earlier usage, and neither does changing or removing it later. Last quarter's usage happened while those projects had no value, so it appears with a `null` tag value. You can still see that spend per project by grouping on `claude_project_id`.